Lucía, a QA engineer reviewing a teammate's Claude Code slash command, notices that it writes a config file straight after prompting the user, without checking what came back. She asks what should happen when the replies are blank. The interactive-commands reference in the plugin-dev command-development skill (anthropics/claude-plugins-official) advises verifying the answers after every call to AskUserQuestion, the tool that collects the user's choices. If they are empty or invalid, the command says that something went wrong, invites the user to try again or supply the configuration manually, shows the alternative approach and exits. Answers that look correct are processed as expected. The reference's wording:

```markdown
After calling AskUserQuestion, verify answers received:

If answers are empty or invalid:
  Something went wrong gathering responses.

  Please try again or provide configuration manually:
  [Show alternative approach]

  Exit.

If answers look correct:
  Process as expected
```